While moving a warehouse inventory assistant from the Claude API to Amazon Bedrock, a developer copies the old configuration file across, including the model name `claude-opus-4-7`. A teammate reviewing the change asks whether that string is right for the new platform.

It isn't, because Amazon Bedrock identifies Claude Opus 4.7 with prefixed model IDs. There are two, depending on how Bedrock is accessed:

| Platform | Model ID |
| :-- | :-- |
| Amazon Bedrock | `anthropic.claude-opus-4-7` |
| Amazon Bedrock (bedrock-runtime) | `global.anthropic.claude-opus-4-7` |

The developer should pick the row that matches the integration. Code that goes through bedrock-runtime takes the ID beginning with `global.`. Claude Platform on AWS is a separate platform from Bedrock, and it keeps the plain `claude-opus-4-7`.